**Can a Claude Code hook call my web service instead of running a script?**

*I have a small policy service running already. Do I need a wrapper shell script, or can Claude Code talk to it directly?*

Claude Code can call it directly with an HTTP hook. Hooks are handlers that Claude Code runs automatically at points in its lifecycle, and one with `"type": "http"` makes a POST request to the address in its required `url` field. The request body is the hook's JSON input describing the event, sent with `Content-Type: application/json`. Your service replies in the same JSON output format that command hooks use, so the response shape carries over if you're migrating a script. Error handling is the part that doesn't carry over: Claude Code treats HTTP hook errors differently from command hook errors.

```json
{
  "type": "http",
  "url": "https://hooks.example.com/pre-tool-use"
}
```